**Q: I assumed Dagster+ MCP was read-only, something for looking at logs and nothing more. Correct?**

No, it can also change things. Dagster+ MCP, the Claude marketplace plugin for Dagster+ deployments, is meant for taking action as well as investigating. Based on what you find in run logs and Insights, you can do three kinds of things directly from the conversation with Claude: materialize assets, launch or rerun work, and create alert policies. After tracing a failure, for example, you could rerun the work and set up an alert policy in the same conversation. The plugin's tool list reflects this, with entries such as `launch_asset_run`, `launch_job_run` and `create_or_update_alert_policy`.